**Why SEP-1036 extended MCP elicitation**

SEP-1036, the Model Context Protocol proposal created 2025-07-22, added out-of-band interactions to the existing elicitation specification as URL mode. Its authors first considered a separate mechanism and decided against it, after discussions with the MCP maintainers, for three reasons. Both would serve the same fundamental purpose of gathering information from users. Two similar but separate mechanisms for one purpose would be confusing and error-prone. The `mode` parameter already separates the two interaction patterns cleanly. The SEP is Final and preserved as a historical record of the accepted design.